**Q: I assumed the search part of Claude's Gadget Flow plugin only turns up product suggestions and can't read the site's reviews or guides. Is that so?**

It does more than suggest products. The skill in question is find-gadgets, part of the Gadget Flow plugin listed in the Claude marketplace. It finds gadgets, products or gift ideas on Gadget Flow, and it can also read a Gadget Flow product page, review or blog guide. The listing says find-gadgets should be used when someone asks to find a gadget or a gift, or asks what Gadget Flow has. So both discovering new items and reading Gadget Flow's own pages, reviews and guides fall under this one skill.